**One of our older jobs sends the `ce-plugins-2026-09-01` beta and a newer one doesn't. They write scan reasons to the same table. Will the values line up?**

Not without normalizing. For `warn` and `fail` assessments, the Claude Enterprise Plugins API spells `content_scan.reason` with underscores, for example `credential_exposure` or `guardrail_tampering`. A request that sends the `ce-plugins-2026-09-01` beta receives the same values with hyphens: `credential-exposure`, `guardrail-tampering`. Convert one form to the other before storing, as in this Python helper:

```python
def normalize_reason(reason):
    return reason.replace("-", "_") if reason else None
```

Both jobs should also handle `other`. The API returns it for any concern outside the named values, including a concern newer than the documented list.